A data engineer at a small logistics firm spends most of her day in Claude Code. She wants an add-on that helps with moving data between systems, and before installing anything she has two questions: who built it, and has Anthropic marked it in any way?

For ETL Integrator, the Claude plugin marketplace answers both questions. The plugin is made by Fibtec Limited, so the publisher is Fibtec and not Anthropic. Its marketplace listing carries the label "Anthropic verified". ETL stands for extract, transform and load, and the plugin is used from Claude Code.

She can check these details on the listing at https://claude.com/marketplace/plugins/etl-integrator, where the maker appears as "Made by Fibtec Limited" and the "Anthropic verified" label appears with the plugin's name.